# Style guide: writing values for Claude project tag keys

Our team adds values to tag key lists through the Claude Admin API, where project tags are in beta (beta header `ce-project-tags-2026-10-09`). A tag key is a category such as `client`, and its list holds values for it. This guide sets out how to write those values.

## The calls involved

Paths are relative to `https://api.anthropic.com/v1/organizations/apps`.

```
GET  /project_tag_keys                               find the key
GET  /project_tag_keys/{project_tag_key_id}          inspect one key
GET  /project_tag_keys/{project_tag_key_id}/values   see existing values
POST /project_tag_keys/{project_tag_key_id}/values   add a value
```

If the category doesn't exist yet, the API won't help, because it can't create tag keys (or projects).

## Write values like this

* Use at least 1 character and at most 256.
* Use spaces and commas where they read naturally, as in `Harbor, Finch and Lowe`.

## Avoid these, because the API doesn't allow them

* Whitespace at the start or end of the value.
* An opening `anthropic:`. Case is ignored, so `Anthropic:internal` is out as well.
* Tabs, line breaks and other control characters.
* Invisible characters such as zero-width spaces. Combined emoji that are held together by joiners fall under this rule.

## Mind the room available

One tag key's list holds up to 250,000 active values. Categories are much scarcer, at 64 active tag keys per organization, so we prefer a new value on an existing key to a request for another key. When the values are applied to a project, one request to set tags can name up to 64 tag keys, removals included.